Lyrenth says its plugin, listed in the Claude marketplace for reading public web pages as clean Markdown, is backed by a web index that Lyrenth built independently. By Lyrenth's own figures, the index holds over 1.9 billion pages and is growing by about 50 million pages a day.